A bug ticket at a travel planning app reads: "Calculator sandbox broken. Asked for 10 miles in kilometers, no command ran." The developer checks the request and finds the tool entry in place.

This is expected behavior for the code execution tool, which lets Claude run Bash commands and handle files in a sandboxed container. Including it makes code available without forcing it. A supported model such as `claude-opus-5-6` answers directly for simple arithmetic and well-known math facts, for factual, conversational or creative requests, and for simple unit conversions or translations.

On a borderline request, the way to get code run is to ask explicitly. In Python:

```python
import anthropic

client = anthropic.Anthropic()

response = client.messages.create(
    model="claude-opus-5-6",
    max_tokens=4096,
    messages=[{"role": "user", "content": "Split a 1,847 euro trip among 6 people, and run code to verify this"}],
    tools=[{"type": "code_execution_20250825", "name": "code_execution"}],
)
```